**Quick one: how do I check whether members are on the newest build of a plugin, and whether it's pinned?**

Read three fields on the plugin object in the Claude Enterprise Plugins API. `served_version_id` names the version members are served, and `latest_version_id` names the newest version. When they differ, a newer version exists that members aren't getting. `served_version_pinned` starts as `false`, turns `true` once the plugin is pinned, and stays `true` from then on.

Both version fields hold IDs prefixed `pluginver_`. Keep them apart from the plugin's own `id`, which starts with `plugin_`, and from `marketplace_id`, which starts with `marketplace_` and identifies the marketplace that holds the plugin.